**Hook events for worktrees, files, subagents and tasks (TypeScript Agent SDK)**

Worktrees have two hook events in the TypeScript Agent SDK, `WorktreeCreate` and `WorktreeRemove`. Related events for the working environment are `FileChanged`, `CwdChanged`, `DirectoryAdded`, `ConfigChange` and `InstructionsLoaded`. Work involving other agents uses `SubagentStart`, `SubagentStop` and `TeammateIdle`, while tasks use `TaskCreated` and `TaskCompleted`. Elicitation has `Elicitation` and `ElicitationResult`. These fourteen strings all belong to the union type `HookEvent`.

```typescript
const worktreeEvents: HookEvent[] = ["WorktreeCreate", "WorktreeRemove"];
const taskEvents: HookEvent[] = ["TaskCreated", "TaskCompleted"];
const agentEvents: HookEvent[] = ["SubagentStart", "SubagentStop", "TeammateIdle"];
```